**Q: I've been prefixing my MCP tool names with the service, like slack_send_message instead of send_message. Is that what's recommended, or am I overdoing it?**

That is the recommended style. The Node/TypeScript guide in Anthropic's mcp-builder skill (for v1 of the MCP TypeScript SDK) says to include the service context in tool names to avoid naming conflicts, and your example is one of its own: `slack_send_message` rather than `send_message`. It also gives `github_create_issue` in place of `create_issue`, and `asana_list_tasks` in place of `list_tasks`. Beyond the prefix, the guide asks for snake_case (lowercase words joined by underscores) and clear, action-oriented names, illustrated by `search_users`, `create_project` and `get_channel_info`.